Sometimes a self-hosted Claude Managed Agents worker (beta) should serve exactly one work item and then return control. This arises when a separate poller, either your own code or `ant beta:worker poll --on-work`, has done the claiming. The `EnvironmentWorker` method for that job is `handle_item()` in Python, `handleItem()` in TypeScript and `HandleItem()` in Go; the call comes back once the worker is done with the item's session. For a long-lived process that takes each new session with no end point, call `run()`, or `Run()` in Go.